Strict schema validation can break a verdict server if it insists that a reserved field exist, or rejects keys it has never seen there. One field in particular calls for tolerance in every case: missing, present, or filled with unfamiliar keys. It is a string-to-string extension map that is empty at present, and no verdict logic should need anything from it. That field is `metadata`, in the prompt frame that Inference hooks send before inference starts. Inference hooks are available only to Claude Enterprise organizations.